Owning 50% or more of an entity's outstanding shares is one of three tests that link legal entities into a single Contributor. Beneficial ownership of the entity also qualifies, and so does the direct or indirect power to cause its direction or management, by contract or otherwise. Meeting any one of them amounts to "control" under the Individual Contributor License Agreement, version 2.2, for Anthropic's Claude for Financial Advisors project.